**I invited the wrong person to our Claude API organization. I believe I can delete that invite through the API while it's still pending. Is that right?**

That's right. Delete Invite, one of the Claude API's beta Organization endpoints, deletes a pending invite. Two other endpoints help you find the invite first. List Invites returns the organization's invites, and Get Invite retrieves a single invite by its ID:

```
GET    /v1/organizations/invites
GET    /v1/organizations/invites/{invite_id}
DELETE /v1/organizations/invites/{invite_id}
```

The last two share a path. A `GET` on `/v1/organizations/invites/{invite_id}` reads that invite, while a `DELETE` on it removes the pending invite.